**Q: I've built rule engines before. What instructions does the Claude Cookbook guide "Content policy enforcement with Claude" give Claude so the compiled rules come out consistent?**

The compiler prompt has six compilation rules, which include these:

1. Split scope (where a rule applies) from violation (the `when` condition that means the policy was breached).
2. Compile a clause that lists several values to one `in` rule, not a copy per value.
3. Turn several requirements into several rules.
4. Prefer an operator on an existing field, then a derived field (a yes/no judgment that the model answers during extraction), then `uncompilable`.
5. Never invent fields.

Items 2 and 3 cover different cases. The synthetic clause barring alcohol and gambling from email became a single rule, `5.2_no_alcohol_gambling_email`, while the three-requirement alcohol clause became three rules.